Farid maintains a recruiting tool and wants his server to hear from Zoom when an interview's transcript is ready, so it knows when to fetch it.

The Zoom plugin's AI Companion Integration guide, in Anthropic's `knowledge-work-plugins` repository, listens for three Zoom webhook events. `recording.transcript_completed` means the transcript is ready. `recording.completed` means recording processing is complete and may include a summary. `meeting.ended` means the meeting is over and the summary will be generated soon. Its example handler reads the meeting UUID from `payload.object.uuid` and responds with status 200. Shortened to Farid's event, it looks like this:

```javascript
app.post('/webhook', (req, res) => {
  const { event, payload } = req.body;
  
  switch (event) {
    case 'recording.transcript_completed':
      fetchAndStoreTranscript(payload.object.uuid);
      break;
  }
  
  res.sendStatus(200);
});
```

In the guide's full version, the other two events are only logged.